Three Amazon Bedrock goals lead down three paths, and none of them uses the ordinary Verification Portal steps for linking a cloud account. Enterprise Frontier Safeguards (EFS) comes with its own setup, and zero data retention (ZDR) for end customers comes with another; each link begins in AWS. The remaining goal, ZDR for your company's own use, opens with a question to your Anthropic account team about how to get started.